**`pdf` skill: generation time**

Anthropic's `pdf` skill, a Claude Skill that creates PDF files through the Claude API's Skills beta, typically needs 1-2 minutes for a simple document. That figure comes from the October 2025 Claude Cookbook notebook "Introduction to Claude Skills", which uses the Python SDK and defaults to `claude-sonnet-4-6`. While the request is running, the Jupyter cell displays `[*]`.